**A public-facing agent and an internal agent**

Consider one Claude Managed Agents (beta) workload that handles text from end users and another, more trusted, that does internal work. If their vaults sit together, anyone able to start sessions for the first can reference the vaults meant for the second, because the ability to start sessions brings access to every vault alongside. The fix is to split vaults by trust level and confine each workload to one place. The unit that provides this separation is the workspace.